Two workspace problems cause an exchange of a JWT for a Claude API access token to fail in Workload Identity Federation. One is membership: the target service account does not belong to the workspace the token would be scoped to. The other is ambiguity: the federation rule is enabled for several workspaces or for all of them, and the request does not name one of those. Since a token covers only one workspace, the request settles the ambiguity by setting `workspace_id`. With a rule enabled for just one workspace, the token takes that workspace.